Performance management spreads beyond dedicated software into meetings, feedback, goals, updates, "and increasingly in the AI tool you open before your email." This observation is the rationale offered for connecting that context into Claude, and it comes from the Claude marketplace listing for Lattice, the plugin whose connection to Claude is named Lattice MCP.